`disabledMcpjsonServers`, the Claude Code setting that lists rejected servers from a project's `.mcp.json` file, doesn't have to be written by hand. When you reject one of those MCP (Model Context Protocol) servers in the approval dialog, Claude Code writes the key for you, and the file it writes to is `.claude/settings.local.json`. The server's status then shows as rejected.